**When does `headersHelper` re-run for a managed MCP server in Claude Desktop?**

*I assumed Claude Desktop only re-runs our `headersHelper` after the credential has already expired, and that the timing is fixed. Is that so?*

No on both counts. The helper re-runs ahead of credential expiry, and you can set the lead time. Claude Desktop v1.21459.0, released 2026-07-14, added the integer subfield `managedMcpServers[].headersHelperRefreshBufferSec` for that purpose. It goes on an entry in `managedMcpServers`, the list of MCP servers in your managed configuration, and it states how many seconds before the credential expires the `headersHelper` runs again.

The default is 60 seconds. A value of 120, for example, would trigger the re-run two minutes before expiry, which leaves a slower helper more time to finish.